**Q: I think I read that Anthropic made a Claude Code plugin whose job is creating other plugins. Did I get that right?**

You did. In its October 9, 2025 announcement of Claude Code plugins, Anthropic mentioned a meta-plugin for creating new plugins among the example plugins it had developed. The other examples it named were for PR (pull request) reviews, security guidance, and Claude Agent SDK development. A Claude Code plugin is a package of any combination of slash commands, subagents, MCP (Model Context Protocol) servers, and hooks, installed with the `/plugin` command.